**`team_chat:update:mention_group`**

`team_chat:update:mention_group`, along with `team_chat:update:mention_group:admin`, is the Zoom granular OAuth scope for changing an existing channel mention group in Team Chat. According to the granular scopes reference in the partner-built Zoom plugin for Claude (anthropics/knowledge-work-plugins), it covers three endpoints: "Add channel members to a mention group", "Remove channel mention group members" and "Update a channel mention group information". None of the three is mapped to the write or delete mention group scopes.